**Claude Code v2.1.361 and PATH**

v2.1.361 is the dividing line for how the Claude Code installer treats PATH, the list of directories a shell searches for programs. If you installed before that version, the installer left your PATH unchanged, and updates don't change it either. Running the install command again has the installer add Claude Code to PATH, unless yours is one of the setups where you add it yourself. To remain on your current channel or version, rerun the command that installs that channel or version.